Wordy workout plans get punished strangely hard in tests of a fitness coaching app that runs on Claude. A plan with accurate exercises but a rambling introduction ends up below a terse plan that ignores the user's knee injury.

Reading the rubric, the list of criteria the judge grades each plan against, explains it. One line says "is concise" and another says "contains no padding or repetition." Both react to the same flaw, so a long plan loses points twice, while the injury oversight costs points once.

A rubric in an eval for a Claude-powered application should be checked so that no two criteria score the same underlying thing twice. The developer compares the criteria in pairs, asks of each pair whether one flaw would trip both lines, and merges the two length criteria into one. A few cases are then graded again and read beside their outputs.